A volunteer is building a shift-signup page for a food bank and needs two answers before writing the Claude login link: where the settings go, and how to be sure that the reply says who logged in.

With signing in with Claude, a beta feature, the authorization request parameters have two possible homes. A standard authorization request carries them in the query string, and a pushed authorization request carries them in its body. Either way, `scope` is required and holds one or more sign-in scopes. It has to include `openid` for the app to get an ID token, the only field in the token response that identifies the person. For an identity plus an email address, the value is:

```
openid email
```

Without `openid`, the token response has no `id_token`, and the access token is no substitute, since sign-in doesn't use it.